**Q: Haiku tops out at 200k tokens of context, right? I've been chunking documents to stay under that.**

That figure belongs to Claude Haiku 4.5, which had a 200k token context window and up to 64k output tokens. Claude Haiku 5.5 raises both limits: the context window, meaning the amount of text the model can work with in a request, is 1M tokens, and a response can be up to 128k output tokens. No code change is needed for the larger limits. Before you stop chunking, check the cost side: long prompts on Claude Haiku 5.5 are billed at higher, long context prices, so one very large request carries a higher rate.